A marketing analytics dashboard has a Claude agent produce charts and spreadsheets for each campaign. The developer wants a panel showing only the files from one particular run.

In the C# SDK, files belonging to a Claude Managed Agents session are listed through the beta Files resource, with the session's ID as the scope:

```csharp
var files = await client.Beta.Files.List(new() { ScopeID = session.ID, Betas = ["managed-agents-2026-04-01"] });
await foreach (var file in files.Paginate())
{
    Console.WriteLine($"{file.ID} {file.Filename}");
}
```

`ScopeID` selects the session, and `Paginate()` supplies the items for `await foreach`. Methods under `client.Beta` generally add their beta header themselves, but this parameter needs more: `ScopeID` requires `Betas = ["managed-agents-2026-04-01"]` on the call. Each item has an `ID` and a `Filename` that the panel can display.